A recipe-planning app lets new users create an account while they add its remote connector in Claude. A week later, one of them opens the app's website and finds only email and password fields. They never set a password, so they can't get in.

Signing in with Claude, a beta feature, needs a Claude sign-in button on the product's login page, placed next to the other options. People who signed up with Claude hold no password with the product, and the button is how they return.

The existing options stay. Some people never see the Claude dialog box that offers **Continue with Claude**, so the login page has to keep working for them. The recipe app's developer also needs a plan for people who lose access to Claude.